**Answering the step-up prompt from a script**

Ingrid's nightly script calls an MCP server through the MCP Inspector CLI, and some nights it stops with `auth_required`. Nobody declined anything, so the failure puzzles her.

The cause is step-up authorization: a request needed scopes the token didn't carry, and the CLI asked on stderr:

```
Proceed with step-up authorization? [y/N]
```

The outcome depends on what stdin delivers:

- `y` continues.
- `N`, or EOF with no answer, declines.
- A non-TTY stdin that sends nothing within 5 seconds fails with `auth_required`, which is distinct from an explicit decline.

Her script left stdin open and silent, which is the third case. Piped input is accepted as long as it is newline-terminated or stdin closes, so she can pipe the answer into her Inspector command with `echo y | ...`. Enterprise-managed step-up shows no prompt at all.